`mcp_toolset`, the Claude Managed Agents toolset that grants access to a connected MCP server's tools, defaults to the `always_ask` permission policy, which pauses calls until you confirm them. Keeping that default is recommended unless fewer approvals are specifically wanted. The alternative `auto` policy has the server evaluate each call, and on an `mcp_toolset` that lets calls to a third-party service run without anyone reviewing them.